For day-to-day development on your own machine, the Claude API can be reached from the `ant` CLI with a short-lived token in place of a static key. You sign in through a browser and the CLI stores the result as an OAuth profile; the command is `ant auth login`. When the host is remote and has no browser, `--no-browser` shows the authorize URL and takes the code in the terminal. Non-interactive workloads are a different case: containers, servers and CI should authenticate with Workload Identity Federation.